**We got a really strange result in our eval: one Claude configuration scored wildly differently from what anyone predicted. Have we discovered something about the model?**

Possibly, but suspect the eval first. In practice, the most surprising eval results usually turn out to be bugs in the eval rather than facts about the model. Before building a theory around the gap, audit the pieces that produced it: the test cases, the harness that runs them against the Claude API, and the grader that scores outputs. The trade is favorable, because an hour of auditing up front routinely saves days of chasing phantom differences, meaning score gaps that come from the eval and not from the systems being compared.